"Will it just go ahead the moment I press Enter?" Lucia, who builds a karaoke-queue app, has written her first Claude agent file and is hesitating over `ant apply` (CLI version 1.30.0 or later).

In an interactive terminal, the command prints a plan and waits for approval. The plan opens with a block showing which credentials, host, organization and workspace will be used. A preview row for each file and a total follow:

```text
Resources will be created with
  credentials   API key (ANTHROPIC_API_KEY)
  host          api.anthropic.com
  organization  1b0c2a4d-6c1f-4f0e-9a57-2e8d1c3b4a5f
  workspace     wrkspc_01JwQvzr7rXLA5AGx3HKfFUJ

Preview  ./claude-lock.json (new)

± Name                    Plan
+ ./agents/summarizer.md  create

Resources  + 1 to create

Apply these changes? (y)es / (n)o / (d)etails
```

Lucia can confirm that the workspace is the one she intends, check that exactly one resource will be created, and then answer `y` to apply, `n` to decline or `d` to see details first.